GitLab Orbit is the component that, according to GitLab's Claude Marketplace listing, keeps AI agents grounded in a team's own project. The agents in question are the Claude-powered ones that teams orchestrate through GitLab Duo Agent Platform. The listing names three kinds of grounding material: repo data, dependencies and current project context. Its stated purpose is that the agents' actions stay accurate.